A product deployed across the Claude API, Amazon Bedrock, Claude Platform on AWS, Claude Models on Google Cloud (Google managed), and both Microsoft Foundry hosting options may need one model that supports compaction with preserved thinking everywhere. That beta lets thinking remain valid in turns kept after the API summarizes older messages. Model lists vary by platform, and only three names appear on all of them: Claude Haiku 5.5, Claude Sonnet 5.5, and Claude Opus 5.5.